A Claude Enterprise organization may find the GitHub integration off, some connectors set to Blocked, "Always allow" disabled for connector tools that make changes, and network egress disabled with its domain list intact. Those four changes, and no others, come from applying the unified HIPAA configuration when the organization starts from the Claude Code and Cowork (local mode) configuration. Each happens only if the setting was on. Accepted terms protect network egress and individual connectors from turning off, but they don't protect the built-in GitHub integration.